To work out when the Model Context Protocol (MCP) Governance Working Group's goals fall due, start from the day its charter was approved, as entered in the charter's Changelog, and count six or twelve months forward. The printed dates of 2027 Q2 and 2027 Q4 rest on an assumed approval in November 2026, while the Changelog entry for Core Maintainer approval reads 2026-10-11. These periods are the horizons of the group's success criteria.